A court may order a status report, or a law school clinic may need a statement ahead of a status conference. In either situation the judge or clerk gets a formal document with four numbered parts: procedural history in brief, current status (discovery, motions or settlement), outstanding matters, and proposed next steps or scheduling. Running `/legal-clinic:status court` drafts it, using the `status` skill of the legal-clinic plugin that Anthropic publishes in anthropics/claude-for-legal on GitHub.